When the Claude Code Discord plugin breaks a long answer into multiple Discord messages, it has to decide which pieces are attached to the message that prompted them. By default just the opening piece is threaded under it, the `first` option. Choosing `all` threads each piece, and choosing `off` leaves every piece unthreaded. The config key that holds this choice is `replyToMode`, stored in `access.json` like so:

```jsonc
"replyToMode": "first"
```